**What's actually inside `message_delta` when streaming from the Claude Messages API?**

Two things worth reading. Its `delta` object holds the final `stop_reason` and `stop_sequence`, which tell you how the response ended, and its `usage` object holds token counts:

```json
{"type": "message_delta", "delta": {"stop_reason": "end_turn", "stop_sequence": null}, "usage": {"output_tokens": 15}}
```

Be careful with `usage`: the counts are cumulative. The `15` here is the running total of output tokens so far, not the number added by this one event. A stream can contain more than one `message_delta`, so summing their counts overstates usage. Replace your stored figure with each new value instead of adding to it.